**Q: My SDK has no constant for Claude Sonnet 5.6, and our calls pass through an LLM gateway. Is there anything to upgrade besides my own code?**

Yes, check both layers. To get the model constant for Claude Sonnet 5.6, update to the latest version of your Claude SDK.

The gateway matters if it adapts requests by model ID, and the same goes for a framework that does this. Use a release that recognizes the new ID, which is `claude-sonnet-5-6` on the Claude API. A release that doesn't know the ID might send settings that Claude Sonnet 5.6 rejects, even if your own code omits them. Sampling parameters such as `temperature` are one kind of setting that can return a 400 error on Claude Sonnet 5.6.